Keeping AI output tied to a firm's own documents, its precedents, and trusted legal sources is a stated design aim of one legal product sold through the Claude Marketplace. The listing for Harvey, which is powered by Claude, says that "everything stays grounded" in those materials while the platform handles complex legal workflows using AI purpose-built for the task.